**Q: I'm only adding a field to my MCP extension, not deleting anything. That can't count as breaking, can it?**

It can, if the new field is required. For Model Context Protocol extensions, a breaking change is any modification that would make existing implementations fail or behave incorrectly. That includes:

- removing or renaming fields
- changing a field's type
- altering the semantics of existing behavior
- adding new required fields

A new optional field is an additive change, while a new required one is breaking. Meaning matters as much as shape: keeping every name and type intact while changing what existing behavior means is breaking too. These four items are examples, and the real test is whether existing implementations would fail or misbehave.